**Q: I have an OAuth user token for PagerDuty. Am I right that only the auth header changes and my requests otherwise stay the same?**

Yes. The endpoint reference of the pagerduty-api skill, part of the PagerDuty plugin in Anthropic's claude-tag-plugins repository, says that OAuth user tokens use the Bearer form of the header instead of the `Token token=` form:

```
Authorization: Bearer <token>
```

Everything else about the request is identical, so calls such as `GET /incidents` need no other change. The reference calls this out as the one detail that the skill's SKILL.md does not cover in its Request setup section, which otherwise handles auth headers.